Flipping a model ID in a config file can send an entire production load to a new model in one moment. For a high-volume Claude API workload adopting Claude Opus 5.6, that isn't the recommended route. Whether the load currently sits on Claude Sonnet 5, Claude Opus 4.8 or any other starting model, the migration checklist calls for a gradual move of heavy traffic.